A birdwatching app lets each feature team choose its own Claude model. The platform engineer needs a list of model IDs for which code that edits chat history deserves review, because Claude's earlier reasoning is replayed in those chats.

The list to use is the supported models for prefix checks on thinking blocks, a stable Claude API feature. A prefix check compares each returned thinking block with the `system`, `tools`, and messages before it. Nine models are supported:

- Fable: `claude-fable-5-2`, `claude-fable-5-1`
- Mythos: `claude-mythos-5-2`, `claude-mythos-5-1`
- Opus: `claude-opus-5-6`, `claude-opus-5-5`
- Sonnet: `claude-sonnet-5-6`, `claude-sonnet-5-5`
- Haiku: `claude-haiku-5-5`

These are the models with preserved thinking. The result of a failed check depends on the model, so the engineer shouldn't assume all nine respond alike. A team that calls none of them has nothing to change for the prefix check.